The `Beta` prefix in the Anthropic C# SDK mirrors the Claude API's split between stable and beta. According to CLAUDE.md in anthropics/anthropic-sdk-csharp, the SDK's beta surface consists of the `client.Beta.*` services and the `Anthropic.Models.Beta.*` namespaces. The same prefix applies to helpers: a public helper that works over beta-only types is given a name of the form `Beta*`.